**How do I get a list of all the user profiles in my org through the Claude API?**

Send a `GET` request to `/v1/user_profiles`. This is the List User Profiles endpoint of the Claude API, and it returns the user profiles that belong to your organization. If you pass no sorting options, the most recently created profiles appear at the top, because the default sort is by creation time in descending order. A minimal call looks like this:

```bash
curl https://api.anthropic.com/v1/user_profiles \
    -H 'anthropic-version: 2026-10-21' \
    -H "Authorization: Bearer $ANTHROPIC_API_KEY"
```

The results come back one page at a time, so a single call may not contain every profile in the organization.